**Q: Two quirks in our setup: we code in a niche language, and one agent tool returns base64 blobs. Could either explain refusals from Claude Fable 5.1?**

Both can. Each makes a false positive from Claude Fable 5.1's safety classifiers more likely, and you see the block as `stop_reason: "refusal"`. The fixes differ.

For the niche language, add information. Tell the model what the language is and how it works, for example by giving it access to the language's documentation.

For the tool, take something away. Tools that return base64-encoded data into the model's context can trigger false positives, and the recommended fix is to remove those tools.